Marcus, who runs a two-person startup, saw two similarly named Anthropic events in San Francisco and could not tell how they differed. He wanted to know which one was about announcements and which one was about people actually using the tools.

Anthropic drew the line in two sentences: "Code with Claude is where you hear what's new. Extended is where you see it in the wild." In that framing, Code with Claude was the place to learn what was new, while Code with Claude: Extended San Francisco, on May 7, 2026, was the place to see it in real use. The Extended program matched that description, offering founder stories, builder deep-dives and laptops-open workshops for independent developers and early-stage founders such as Marcus.